**Holding unvalidated data in anthropic-sdk-python**

Data that hasn't been validated does not call for a second, more lenient version of a model. `BaseModel.construct()` already skips validation, so contributors to Anthropic's Python SDK use it for this case. The same conventions settle how structured data is defined in the first place: every record, even one used only internally, is a `BaseModel` from `anthropic._models`, and `@dataclass` is off the table. These rules appear under "Data and types" in the CLAUDE.md file of anthropics/anthropic-sdk-python.